**Q: Building a test fixture for a brand-new Claude Tag channel created with nothing but instructions. What should the mocked fields contain?**

With the Claude Tag API (beta, Claude Enterprise organizations only), five fields come back `null` in both `settings` and `sources`: `enabled`, `model`, `environment_id`, `guest_policy`, and `reply_mode`. Only `instructions` has a value. In `sources`, which records the level each stored value comes from, it's a list pointing at the channel itself. The relevant excerpt:

```json
{
  "settings": {
    "enabled": null,
    "instructions": "Answer in the language of the question.",
    "model": null,
    "environment_id": null,
    "guest_policy": null,
    "reply_mode": null
  },
  "sources": {
    "enabled": null,
    "instructions": [
      {
        "type": "slack_channel",
        "slack_channel_id": "slch_011CZkZmRt4vNq8sHbYw2KdX"
      }
    ],
    "model": null,
    "environment_id": null,
    "guest_policy": null,
    "reply_mode": null
  }
}
```

The `slack_channel_id` there matches the channel's own `id`.